**Sending a follow-up prompt to a forked conversation**

To ask a new question on top of a branched history and print the reply, a Python app using the Claude Agent SDK iterates over `query()` with `async for` and watches for the `ResultMessage`, whose `result` holds the answer. What ties the call to the branch is the `resume` option, set to the ID that `fork_session()` (v0.1.51+) returned.

```python
MODEL = "claude-haiku-5-5"
resume_opts = ClaudeAgentOptions(
    model=MODEL, cwd=DEMO_DIR, max_turns=1,
    allowed_tools=[], setting_sources=[],
    permission_mode="default", resume=fork.session_id,
)
async for msg in query(prompt="Give me three more names.", options=resume_opts):
    if isinstance(msg, ResultMessage):
        print(msg.result)
```

This example uses `max_turns=1` and an empty `allowed_tools` list, with `DEMO_DIR` as the project directory.